The `incident-investigate` skill in Anthropic's claude-tag-oncall plugin has a checklist that separates a monitor's evaluation window from how long a problem really lasted. Its example is a monitor with a 15-minute window that can still be red ten minutes after a two-minute blip ended. The instruction is to read the raw series at native resolution and state how long the condition actually held. A related item, "Already over", says to check whether the signal has recovered before starting, say so immediately if it has, and then decide whether it still needs explaining.